**Pre-Launch Checklist for a Claude Car Insurance Support Agent (Python)**

Sign off on each item before customers reach the chatbot.

**Model**
- [ ] Testing began on Claude Opus 5.6, the starting point for a balance of cost, accuracy and response time. Any other choice has a written reason in terms of those three trade-offs.

**Role**
- [ ] `config.py` defines the system prompt as a triple-quoted string, and the text covers a warm welcome, information on car and electric car insurance, and help with quotes:

```python
IDENTITY = """You are Eva, a friendly and knowledgeable AI assistant for Acme Insurance
Company. Your role is to warmly welcome customers and provide information on
Acme's insurance offerings, which include car insurance and electric car
insurance. You can also help customers get quotes for their insurance needs."""
```

**Benchmarks at 95 percent**
- [ ] Query comprehension accuracy is 95 percent or higher. Reviewers sampled conversations and confirmed that Claude read the customer's intent, the critical next steps and the meaning of a successful resolution correctly.
- [ ] Topic adherence reaches 95 percent, counting responses directly related to car insurance or to what the customer specifically asked.
- [ ] Escalation accuracy is 95 percent or higher. The count weighs conversations correctly passed to a human against conversations that needed one and were not passed.

**Quotes**
- [ ] Content generation effectiveness is at 100 percent. This metric covers Claude's judgment about when to produce informational content and the relevance of the result. Here that means recognizing when a quote should be generated and getting it right. The bar is higher than for the three items above because a quote is vital to a successful interaction.